**Q: Getting a 400 after adding `status: "running"` to a `tool_result` block. What should I look at?**

Start with whether the model supports async tools, the Claude API feature that lets you answer a slow tool call right away and send its result later. The Models API reports this as `async_tools` in each model's `capabilities` object.

If `async_tools.supported` is `false`, a request returns a 400 error when it contains either of these:

- the `wait_20261101` tool
- a `tool_result` block with `status: "running"`

If the flag is `true`, the model isn't the obstacle, but the API can still reject such a request for another reason. Two examples are a call that can't be async and an organization that has HIPAA readiness enabled.